After 15 minutes without progress, the coding agent of the AWS re:Invent 2025 demo pauses and asks four questions with the Think tool: "Assumptions I'm making?", "What haven't I checked?", "Can I simplify the problem?" and "Should I try a different approach?" It then saves its work with `git add .` and `git commit -m "WIP: Debugging [issue]"`. Finally it weighs implementing the feature differently, finding a simpler solution, or working around the issue temporarily. This routine is the 15-Minute Rule in `prompts/DEBUGGING_GUIDE.md` of anthropics/riv2025-long-horizon-coding-agent-demo, now archived.